Running the right function with the right values requires knowing which tool Claude picked and what it passed. The tool appears under `name`, and the values appear in the `input` object, such as a `city` of `"San Francisco"`. An `id` beside them labels this particular call. All three belong to the content block whose `type` is `"tool_use"` in the Claude Messages API.

```json
{"type": "tool_use", "id": "toolu_01T1x1fJ34qAmk2tNTrN7Up6", "name": "get_weather", "input": {"city": "San Francisco"}}
```